Thinking blocks may remain in the conversation history when a refused Claude batch request is resent to a second model. A refused request is one in a Message Batch (asynchronous Messages API processing) whose result has the stop reason `refusal`. The request's settings do not get the same free pass: they were chosen for the first model, they must fit the second one, and they need checking before the retry goes out.